**The Claude Console Workspace that cannot be renamed, archived or capped**

Five actions are unavailable for one particular Workspace in a Claude Console organization: renaming it, giving it another color, archiving it, deleting it, and setting a spend limit on it. That Workspace is the default Workspace. Managing it happens on the API keys page at platform.claude.com/settings/keys, where it appears as "Default" in the Workspace dropdown menu.